A test setup with both a custom server address and a proxy needs one import line and one constructor call in the Anthropic Python SDK:

```python
from anthropic import Anthropic, DefaultHttpxClient

client = Anthropic(base_url="http://my.test.server.example.com:8083", http_client=DefaultHttpxClient(proxy="http://my.test.proxy.example.com"))
```

The server address, port 8083 included, is the value of `base_url`. The proxy address is given one level deeper, to the SDK's own HTTP client class, which retains default timeouts and connection limits. That class is `DefaultHttpxClient`, and the resulting object becomes `http_client`. Never put a client from the `httpx` package in that position.